# Backlog triage: three automation requests for a product built on Claude

A product team sorted these requests by the Claude Platform tool that fits and by the safeguards each one needs. The computer use tool, `computer_toolset_20260801`, gives Claude screenshots plus mouse and keyboard control of a desktop that the team's application operates.

**Request A: collect opening hours from store websites.**
Everything happens inside webpages, so the browser use tool is the closer fit. Its member tools work on the page directly, reading it and acting on it, and no full desktop environment is required.

**Request B: rename layers in a desktop image editor.**
This leaves the browser, so computer use applies. The reviewer asked where screenshots of the editor end up. Since the tool is client-side, the team's own environment captures and stores the screenshots and files; Anthropic does not. Computer use is eligible for zero data retention (ZDR), although Covered Models are subject to restrictions.

**Request C: install a desktop app, accept its terms and pay for a license with the user's saved login.**
Computer use can drive the installer, but the request needs changes. Account login information is sensitive data that the model should not be given, to prevent information theft. Agreeing to terms of service and completing a payment should each wait for a human's confirmation, and so should a cookie prompt or any other step with meaningful real-world consequences.

**Gate for B and C.** Computer use brings risks distinct from standard API features, and internet access raises them. Neither request ships until end users have been told the relevant risks and have consented.